The technical co-founder of a bookkeeping startup is sketching an assistant that will read clients' files and work through several steps. Before writing code, he wants to know what his basic options are for building on Claude.

There are two ways. The first is the Messages API, in which he writes each request and any agent loop himself. The second is Claude Managed Agents, now in beta, which runs the loop and the tools for him, reads files he uploads, and has prompt caching and compaction built in.

The choice comes down to who runs the loop. If he wants to write it, the Messages API fits, and it is what the Claude Academy course on giving Claude the right context uses. If he wants it run for him and accepts a beta, Claude Managed Agents fits.